Three regional teams at a bike-share company each host tools for the same kind of fleet-maintenance agent, one in Python, one in TypeScript and one in Go. All three use Claude Managed Agents self-hosted sandboxes, where the team's worker executes tool calls, and all wake that worker from a `session.status_run_started` webhook. They want one agreed way to reply to the webhook while work continues.

The drain, which claims queued work items and services them, cannot be awaited in the handler because a session run outlives the delivery timeout. Each language has its own way to run it in the background:

- Python: `asyncio.create_task(drain())`. Hold a reference to the returned task if the web framework may garbage-collect it.
- TypeScript: a detached promise.
- Go: a goroutine off `context.Background()`.

In all three, the process must keep running until the drain is done.